**Cleaning up leftover test environments: which Python call?**

*I've piled up a dozen Claude Managed Agents environments while experimenting. Most can go, but one I only want frozen.*

The Python SDK offers two ways to retire an environment (the sandbox configuration that sessions reference) in the Managed Agents beta:

```python
# Freeze it: read-only, no new sessions
client.beta.environments.archive(environment.id)

# Remove it
client.beta.environments.delete(environment.id)
```

Use `archive` on the one you want frozen. It becomes read-only, and no new session can be started on it. Use `delete` on the throwaway ones. Both methods take the environment's ID. Environments persist until you make one of these two calls, so the leftovers will not disappear by themselves.